Getting from an empty folder to a tested Enterprise Frontier Safeguards (EFS) bucket on Amazon S3 takes five moves. First, save the Claude Console's Terraform file, unedited, alone in a directory reserved for that bucket. Second, load credentials for the AWS account that will own it, with Terraform 1.5+ and an AWS provider in the range `>= 5.0, <= 6.75.0`. Third, run `terraform init`. Fourth, apply in us-east-1 or the region in the Console's command, and read the plan first:

```bash
AWS_REGION=us-east-1 terraform apply -var "bucket_name=<bucket name>" \
  -var "organization_id=<organization id>" -var "region=us-east-1"
```

The fifth move is the Console's "Test setup" button.